Server settings control five features that start out off on a freshly installed self-hosted Claude Managed Agents server: MCP servers, Git repositories, web tools, environment variable credentials, and the Files API. Set up the ones that your application uses before you create its agents. Without the relevant setting, an agent that names an MCP server can't be saved, a session with a `github_repository` resource can't be created, and neither can an `environment_variable` credential.